**Which cases to read and which to score on**

Someone iterating on a Claude-powered app against an eval needs transcripts to learn from and a number to report, and the two must come from different cases. Reading happens on the train cases, whose failures motivate each edit. Reporting happens on cases that nobody opened and whose content influenced no edit. If that separation breaks, a rising score may only show that the app was fitted to the cases it is graded on. The unopened group is the held-out test split, and it supplies the headline figure of the hill-climbing run.